`lease_extended` is a boolean field of `BetaSelfHostedWorkHeartbeatResponse`, the object returned by the Claude API's beta Record Heartbeat endpoint (`POST /v1/environments/{environment_id}/work/{work_id}/heartbeat`). Heartbeats are recorded to maintain the lease on a work item in a self-hosted sandbox environment, and `lease_extended` tells the caller whether this heartbeat succeeded in extending that lease.